**Who sees a Claude Tag token once, and who sees it repeatedly**

How often a given Claude Tag identity token turns up depends on the kind of federated agent access connection. Gateways get one token over and over, because it is reused for a session's requests for about five minutes or until the gateway answers 401. Once per exchange is the rule elsewhere, and it applies to Google Cloud and to an authorization server, both of which receive the token through a token exchange.